Typing nested JSON into a terminal is wearing down a developer who is prototyping a recipe-scaling assistant. Each test request needs quoted keys inside shell quotes, and one missing quotation mark breaks the call.

With the `ant` CLI, Anthropic's command-line tool for the Claude API, request bodies are built from typed flags. A scalar field, meaning a single value such as a name, maps directly to a flag. A structured field, meaning an object or nested value, accepts relaxed-YAML syntax, in which keys need no quotes:

```sh
ant beta:agents create \
  --name "Recipe Assistant" \
  --model '{id: claude-opus-5-6}'
```

Here `--name` is scalar and `--model` is structured. Strict JSON works for structured fields as well, so `--model '{"id": "claude-opus-5-6"}'` is also accepted, which suits values that already exist as JSON. The example creates a Claude Managed Agents agent, a beta resource found under the `beta:` prefix.